**The /clear command in Claude Code**

`/clear` is a Claude Code command that clears the conversation history.

```
/clear
```

Its purpose is to reset context, meaning the material that has built up in the conversation so far. It differs from `/init`, another Claude Code command, which scans a codebase and summarizes the findings in a `CLAUDE.md` file that Claude reads automatically in future conversations.